Priya looks after the plugins that her company deploys to its engineers' Claude Code installs. Months ago she noticed that one enabled plugin never ran because Claude Code refused it: a display field in its `plugin.json` file was malformed. She left it enabled and forgot about it. After an update, engineers reported that hooks from that plugin were firing.

The explanation is in Claude Code 2.1.326, released November 16, 2026. That version changed how enabled plugins refused for a malformed `plugin.json` display field were handled: they started loading, together with their hooks and MCP servers. The release asked administrators to check the plugins they deploy. Priya should review every enabled plugin, including those she assumed were inactive, and decide whether she still wants its hooks and MCP servers running. Running `claude --version` shows whether a machine has reached 2.1.326.